Priya is writing her first Claude Code mod, a plugin directory whose code hooks into Claude Code's events, and she keeps guessing at names by trial and error. The full list already exists. The type declarations at `mods/types/claude-code.d.ts` in the `anthropics/claude-code` GitHub repository document every event, mods API method, and prop that a mod can use, and the comment above each entry explains what it does.

Priya should watch one detail. The GitHub copy can describe a Claude Code version that is newer or older than the one on her laptop. When a name from GitHub doesn't match what her installation does, she searches the copy of the declarations that Claude Code writes into her mod's own directory, because that copy matches the version she runs.